Amazon Bedrock is the route through which Zendesk serves Claude for its custom agents. Zendesk already runs its infrastructure on Amazon Web Services (AWS), and it keeps model processing in the AWS hosting regions it already uses, which helps it meet customers' data-residency and governance requirements. Zendesk says the arrangement also means its customers don't have to approve or manage an additional cloud subprocessor.